`generateVideoSDKJWT` is the Node.js token generator in the Zoom plugin's Session Join Pattern guide for the Zoom Video SDK. It relies on the `jsonwebtoken` package, calculates `iat` as `Math.floor(Date.now() / 1000) - 30`, and returns `jwt.sign(payload, sdkSecret)`. The guide's Python counterpart accepts `session_key` and `user_identity`, but this function offers neither.

```javascript
const jwt = require('jsonwebtoken');

function generateVideoSDKJWT(sdkKey, sdkSecret, sessionName, roleType = 1) {
    const iat = Math.floor(Date.now() / 1000) - 30;
    const exp = iat + 60 * 60 * 2; // 2 hours

    const payload = {
        app_key: sdkKey,
        iat: iat,
        exp: exp,
        tpc: sessionName,
        role_type: roleType // 0=participant, 1=host
    };

    return jwt.sign(payload, sdkSecret);
}
```